Which end user's content did an Anthropic reviewer open? A developer at a resume-writing service built on the Claude API is about to answer that with a home-made lookup table from message IDs to users.

If the content was created under a user profile, the event already carries the link. Access Transparency records human views of covered content by Anthropic personnel as `anthropic_access` activities on the Compliance API Activity Feed. Their `user_profile_id` field names the user profile that the accessed or preserved content was created under. It is a string in tagged ID format, `uprof_...`. Preservation events of type `cmek_preserve` carry the same fields as access events.

The field is conditional: it is present only when the content was created under a user profile. Events about other content come without it, so the developer's code must treat `user_profile_id` as optional.